**`input.coordinate` and `input.text` on `left_click`**

`input.coordinate` holds the `[x, y]` target of a `left_click` in a TypeScript driver for the beta computer toolset. It can be null or undefined, which means click wherever the cursor is; a scroll with no `coordinate` also acts at the cursor. No conversion applies in that case, so scale only when a point is present. `input.text` names a modifier to hold while clicking, such as `"shift"`. Here `toDisplay()` is your screenshot-to-display helper and `display` is your desktop wrapper.

```typescript
protected override async left_click(
  ctx: BetaToolsetCallContext,
  input: BetaComputerLeftClickInput
): Promise<void> {
  const point = input.coordinate ? toDisplay(input.coordinate) : input.coordinate;
  await this.display.click(point, input.text);
}
```